Natural language commands are how users are meant to create and manage automations that span their business applications, according to Celigo, and the company says security and governance are not compromised in the process. This claim comes from the Claude marketplace listing on claude.com for the Celigo connector, from the maker of integrator.io.